Brief-section-drafter, a skill in the litigation-legal plugin of Anthropic's claude-for-legal repository, has Claude generate a 1-page summary when a non-lawyer says no attorney has reviewed a draft before filing. The user brings the summary to an attorney. It covers which part of the brief was drafted, its tie-in to the case theory, the authorities relied on, and any unresolved `[VERIFY]`, `[UNCERTAIN]` or `[CITE NEEDED]` markers, which flag unconfirmed facts, unconfirmed law and unpinned cites. It also lists what could go wrong and what to ask the attorney before filing.